`trace.getTracer("my-service")` returns the OpenTelemetry tracer that a TypeScript application uses to open its own span around an Anthropic SDK call. The tracer's `startActiveSpan` takes a span name and an async callback. The SDK call, here the beta method `client.beta.sessions.events.send` on an existing `session`, runs in `try`, and `span.end()` runs in `finally`.

```typescript
import { trace } from "@opentelemetry/api";

const tracer = trace.getTracer("my-service");

await tracer.startActiveSpan("summarize_issues", async (span) => {
  try {
    await client.beta.sessions.events.send(session.id, {
      events: [{ type: "user.message", content: [{ type: "text", text: "Summarize the open issues" }] }],
    });
  } finally {
    span.end();
  }
});
```